**We're a long-time customer, so we're grandfathered out of the thinking-block check, right?**

*A teammate says only new accounts see "Invalid `signature` in `thinking` block. The block is bound to a different conversation." We've used the Claude API for ages, so can we skip the refactor before moving to Claude Sonnet 5.6?*

No. How long an account has existed doesn't rule out that 400, and on Claude Sonnet 5.6 the history-editing check covers every account. The error fires when the system prompt, tool list or an earlier message has changed since a thinking block was produced.

The remedy is also identical for old and new accounts. Recover by stripping the affected thinking blocks or by using the beta `"drop_block"` setting, then change your harness so that it stops editing history.